**Path matching on an LLM gateway for Claude Code**

Path matching is the way an LLM gateway should route Claude Code's requests: it matches on the path, not the full URL. Inference requests in the Anthropic Messages format carry a query string, and the method suffixes of Google Cloud's Agent Platform (formerly Vertex AI) attach to the publisher model path:

```
/v1/messages?beta=true
/projects/{project}/locations/{location}/publishers/anthropic/models/{model}:streamRawPredict
```

In the first line, the path to match is `/v1/messages`.